A network team preparing a firewall for videos inside Claude Desktop on 3P (third-party mode) artifacts allows four hosts: `www.youtube-nocookie.com` for YouTube, `player.vimeo.com` for Vimeo, `www.loom.com` for Loom, and `drive.google.com` for Google Drive. The hosts that serve each site's videos must be allowed too. The managed-configuration key behind this feature is `artifactsEmbeddedVideosEnabled`, called "Allow embedded videos in artifacts" in the app.